**Q: Funny thing: Claude Code used to show me a confirmation box before skipping permissions, and now it doesn't. I also found a line in my settings that I never wrote. Are these related?**

Yes, if the line is this one:

```json
{
  "skipDangerousModePermissionPrompt": true
}
```

Once you accept that confirmation dialog, Claude Code writes `true` to `skipDangerousModePermissionPrompt` in your user settings, `~/.claude/settings.json`. With the key set to `true`, Claude Code skips the dialog it would otherwise show before a session enters `bypassPermissions` mode, the mode that runs everything without asking. This covers both ways in: the `--dangerously-skip-permissions` flag and `defaultMode: "bypassPermissions"` under `permissions`. You can also add the key yourself to skip the dialog.